**Since webhooks are just notifications, I assumed session transcripts disappear once a Managed Agents session wraps up. True?**

No. In Claude Managed Agents (beta), a session is a stateful resource, and its transcript persists until you delete it. Getting notified by webhook doesn't change that. Managed Agents, webhooks included, is not eligible for zero data retention (ZDR). The one exception is self-hosted Managed Agents under Legacy ZDR. To get rid of a transcript, delete it yourself. If your endpoint subscribes to the `session.deleted` webhook, it is notified when a session is permanently deleted, and no object remains to fetch after that event.